**Q: Once it's connected, the agent in the Sentry triage Managed Agents quickstart gets every tool on Sentry's MCP server, doesn't it?**

No, it has four tools enabled. The agent in the Sentry triage quickstart (anthropics/claude-quickstarts, `managed-agents/sentry`) uses `mcp_servers` together with a fail-closed `mcp_toolset`. The enabled tools are `search_issues`, `search_events`, `get_sentry_resource` and `analyze_issue_with_seer`. With Sentry's hosted MCP server at `https://mcp.sentry.dev/mcp`, the agent ranks the last 24 hours of issues and, when available, asks Seer for root-cause analysis and remediation guidance before writing `TRIAGE_REPORT.md`.